# Writing the dry-run text for a Compliance API deletion tool

A tool that deletes claude.ai content through the Compliance API (Claude Enterprise only) benefits from a dry-run mode that prints consequences before acting. Successful deletes of chats, files, project documents, and projects are permanent and have no recovery window, so the preview is the operator's last look. The same preview should state what can be left behind, because a delete does not always clear related content.

Suggested wording per target:

| Target | Endpoint | Preview text |
| --- | --- | --- |
| Chat | Delete chat | Removes the chat, its messages, and files attached to those messages. The chat cannot be restored and drops out of list responses. |
| Chat file or project file | Delete file | Removes this file. A copy in a chat's session in the cloud is not removed. |
| Project document | Delete project document | Removes this one document, identified by ID. |

Chats in the unified Claude experience need an extra line: the cloud sessions started for the chat are deleted with it, while any sessions that those sessions started are not. Projects and files in the new projects experience have their own delete rules, so the tool should handle them as a distinct case.

After the real call, the tool reports from the confirmation envelope, which holds `id` and a `type` discriminator. In Python, with `body` as the parsed response of Delete chat:

```python
if body.get("type") == "claude_chat_deleted":
    print("confirmed", body["id"])
else:
    print("not confirmed", body)
```

`claude_chat_deleted` applies to chats alone. The expected values for the other endpoints come from each endpoint's response schema.